**Q: Doc + chunk request for contextual retrieval. Where does `cache_control` go?**

On the document block only. The Claude Cookbook guide "Enhancing RAG with Contextual Retrieval" (September 13, 2024) sends one user message with two text blocks. The first holds the full document in `<document>` tags and carries `"cache_control": {"type": "ephemeral"}`. The second holds the chunk prompt and has no `cache_control`. In the Anthropic Python SDK:

```python
messages=[{
    "role": "user",
    "content": [
        {"type": "text",
         "text": f"<document>\n{doc}\n</document>",
         "cache_control": {"type": "ephemeral"}},
        {"type": "text", "text": chunk_prompt},
    ],
}]
```

`chunk_prompt` is the text containing the chunk and the request for a short context. With this layout, prompt caching stores the full document and reuses it across that document's chunks, while the chunk block changes with each request.